# Worked example: an unattended Python Agent SDK job on Claude Code 2.1.285

Suppose a developer runs a long job through the Python Agent SDK on top of Claude Code 2.1.285, connected through a gateway, with telemetry off and no permission mode configured. Five changes from that version shape the run.

**Start.** The session begins in auto mode. Version 2.1.285 made `claude -p` and Python Agent SDK sessions start that way, like interactive sessions, when they are on a third-party provider or have telemetry off and no mode is configured. `--permission-mode` still overrides it. The one-time offer to make auto mode the default also began appearing on third-party providers and with telemetry off, when user settings default to another mode.

**Tools.** The job's Agent SDK MCP server is set to `alwaysLoad`, but one tool sets its own `_meta['anthropic/alwaysLoad']` to false. That tool stays deferred. Servers from `--mcp-config` or a plugin follow the same rule.

**A slow command.** A test suite is started in Bash with `run_in_background`. At the default `timeout` it stops after 30 minutes, and Claude is notified. The limit can be at most 2 hours, and PowerShell commands are treated the same way.

**Delegation.** A subagent working in auto mode hands its report to its caller, and its run ends there, without extra turns that would reach no one.

**A fallback request.** One call becomes a non-streaming fallback request. Because the developer turned partial messages on, a `ping` stream event arrives every 30 seconds, as it would on the Anthropic API or Claude Platform on AWS. If the request times out, `CLAUDE_CODE_NONSTREAMING_TIMEOUT_RETRIES` caps the re-sends.